**How a third-party agent product should authenticate**

A developer shipping an agent to customers might want them to sign in with claude.ai and use its rate limits. Anthropic does not allow that for third-party products without prior approval, and building on the Claude Agent SDK creates no exemption. The route to take is API key authentication, which means either a key from the Claude Console or one of the SDK's supported third-party API providers, such as Amazon Bedrock or Microsoft Foundry.